Account binding limits where a `thinking` block can be reused: blocks from Claude Haiku 5.5, Claude Fable 5.2, Claude Mythos 5.2, Claude Opus 5.6 and Claude Sonnet 5.6 work only in the account that produced them or in one linked to it. When a Claude Haiku 5.5, Claude Fable 5.2 or Claude Mythos 5.2 block is dropped for crossing accounts, the reported reason is `organization_binding_mismatch` on the Claude API and, where offered, on Google Cloud Vertex AI.